**Worked example: matching Patch Tuesday work to the Automox plugin for Claude**

An administrator who uses Automox wants to get ready for Patch Tuesday with Claude's help. The Automox MCP (Model Context Protocol) server names that task in its Claude marketplace listing, which says users can prepare for Patch Tuesday simply by asking. The listing makes the same claim for managing devices, checking compliance posture, running policies, browsing the worklet catalog and driving Splashtop remote-control sessions.

**Finding a prompt.** The server has six workflow prompts, and `patch_tuesday` is the one named for this task. The other five are `audit_policy`, `investigate_device`, `onboard_group`, `security_posture` and `triage_failure`.

**Finding an interface.** The server's 14 MCP resources include interactive MCP App UIs. For approvals, the matching one is patch-approval review. If the administrator also plans policy changes or remediation, there are interfaces for policy blast-radius review and remediation-apply review. Two more cover compliance triage and RBAC (role-based access control) access certification.

**Finding the tools.** Going by their names, the policy and patch tools line up with the administrator's likely needs:

- Approving or declining a patch: `decide_patch_approval`
- Working with policy windows: `create_policy_window` and `check_window_active`
- Changing, copying or removing a policy: `apply_policy_changes`, `clone_policy` and `delete_policy`
- Linking policies to a saved search: `assign_policies_to_saved_search`
- Applying remediation: `apply_remediation_actions`

In this example the administrator has found a prompt, review interfaces and tools that each relate to the same patching task, and the request itself is made to Claude in natural language.